Server-side fallback leaves streamed text intact at a handover, the point where a second model takes over a refused request inside the same Claude API call. The fallback model continues from whatever has already streamed, so an app removes nothing from the display and keeps appending new text. One exception applies at the end of the stream: if the stop reason is `refusal`, no model answered, and the app should discard the text. The feature is in beta, with the header `server-side-fallback-2026-07-01`, on the Claude API and on Claude Models on Google Cloud (Anthropic managed).